Help text for a dance-studio franchise's IT dashboard has to answer one question beside each Claude security item: who or what decided this result? The developer's first draft said "checked by Anthropic" everywhere, which is wrong for many rows.

Security posture, the claude.ai page that rates settings against Anthropic's recommended controls, sorts controls into three kinds:

- **Automatic control**, such as `sso_enabled`: an automatic check decides, unless an attestation (a person's recorded statement about the control) is in effect.
- **Manual control**, such as `oauth_conditional_access`: a person decides, because Anthropic cannot read the setting.
- **Information-only control**, such as `allowed_invite_domains`: nothing decides. It has no recommended value, so it is reported without a rating.

Three versions of the help text, one per kind, describe the rows correctly, and the automatic version should mention that an attestation can take the check's place.